Tomás, a freelance translator on Claude's Pro plan, wants Claude to follow a set routine for his projects, and he has no company administrator to ask. On individual plans (Free, Pro, Max, and Ultra), he can turn on skills himself. Skills give Claude access to specialized knowledge and workflows.

He opens Settings > Capabilities and makes sure that Code execution and file creation is enabled. If he can't find that label, he should look for Create and edit files, which is the name of the same setting in the updated Settings layout. He then toggles individual skills on or off as needed.

From his skills list, Tomás can enable example skills and also upload skills of his own.